A freelance engineer is registering an app that will read to-do items in Zoom and post remarks on them. At the permissions step she wonders whether one broad permission will cover everything the app does.

The Tasks reference in the partner-built Zoom plugin, kept in Anthropic's knowledge-work-plugins repository, warns against assuming that. It says that scope names, the permissions an app requests, are defined per operation in the Zoom Tasks API and frequently use granular names. The reference lists endpoints and operation IDs but no scopes, and it directs readers to check the Zoom API Hub operation page for the exact scopes before implementation. For her app, that means looking up each operation she plans to call, such as `getMyTasks` for listing tasks and `addComment` for adding a comment, and noting the scopes each page gives before she builds.